**Q: Could I make someone both an organization owner and a regular user in Claude Enterprise? She manages settings but also chats with Claude daily.**

One role is the limit. Every member of a Claude Enterprise organization holds a single organization role, so you choose one for her. Primary owner, organization owner, and user are examples of these roles.

Custom roles work through a separate mechanism. Groups connect members to custom roles, and groups belong to the parent organization, the layer that holds a company's linked organizations. The Claude Enterprise organization itself is managed from Organization settings at claude.ai/admin-settings.